A property-management app built its tenant chat on message threads in the Claude API. Maintenance conversations run long, and the developer plans a button that condenses the history whenever a staff member clicks it.

The feature behind such a button would be compaction on demand, a beta in which the app sends a request using the `compact-2026-09-04` header and the top-level `compaction` parameter, and Claude writes a summary of older turns on the server. That plan has an obstacle: compaction on demand is not available with message threads.

The recommendation to prefer on-demand compaction holds wherever it is available, and threads fall outside that. The developer should look at compaction at a token threshold, the other beta kind, whose documentation has a "Message threads" section. With that kind, the API compacts when input tokens reach a trigger the developer sets, so a staff click doesn't decide the timing.